# Dialogue: Scripting the EFS Bucket Connection

*Two engineers are preparing their company to offer Enterprise Frontier Safeguards (EFS) to customers on Claude Platform, using the Admin API.*

**Tomas:** Will this script run for each new customer?

**Adaeze:** No. It prepares our organization, and that happens once: terms, then bucket, then the workspaces for customer traffic. We keep that order because some settings are permanent. If we were on Amazon Bedrock we would follow its own procedure instead.

**Tomas:** I have the credential meant for onboarding calls. Can the script use it?

**Adaeze:** It needs a different one. Connecting the bucket and creating the EFS workspace follow the Admin API steps for customer-owned storage, and those calls take a credential from the "Authenticate your requests" procedure.

**Tomas:** When I register the bucket, which user profile ID goes in?

**Adaeze:** Leave it out. Our bucket is registered with no user profile ID.

**Tomas:** Then does the bucket matter for requests that do carry one?

**Adaeze:** It does. The bucket has to be able to receive Transcripts, meaning readable copies of prompts and responses, along with Safety Cases. Without a bucket like that, we get no Safety Cases for requests with a user profile ID.

**Tomas:** We also plan to use a customer-managed key. Should the script create, validate and attach it in one pass?

**Adaeze:** Create it and validate it, then stop. During the bucket connection we halt before the attach step.